**My samples were sequenced to very different depths. I believe the scvi-tools skill handles that by passing log-transformed total counts as a continuous covariate. Correct?**

Yes. The sysVI batch-correction reference in the scvi-tools skill (bio-research plugin, anthropics/knowledge-work-plugins) adds depth as a continuous covariate. It creates a `log_counts` column by applying `np.log1p` to each cell's `total_counts`, then lists that column in `continuous_covariate_keys` when calling `scvi.model.SCVI.setup_anndata`. The same call sets `layer="counts"` and `batch_key="sample"`.

```python
adata.obs["log_counts"] = np.log1p(adata.obs["total_counts"])

scvi.model.SCVI.setup_anndata(
    adata,
    layer="counts",
    batch_key="sample",
    continuous_covariate_keys=["log_counts"]
)
```